One beta value, `server-side-fallback-2026-07-01`, covers both the `"default"` form and the array form, whereas `server-side-fallback-2026-06-01` is listed for the array form only. Both apply to the first-party Claude API. Applications on Claude Platform on AWS should rely on the SDK middleware, because support there is unconfirmed, and those on Microsoft Foundry, Vertex AI or Amazon Bedrock have no support. The feature these betas enable is server-side `fallbacks`.